**Inheriting a deployment and finding its controls**

A colleague has moved teams, and a developer at an agricultural co-op now owns the link between Claude and the co-op's private grain-pricing service. She needs to adjust how it runs, but doesn't know which settings govern it.

The link is an MCP tunnel in Claude Enterprise, through which Claude reaches the co-op's MCP server. A tunnel is set up with Helm or with Docker Compose, and it is configured through proxy settings and chart values. The Configuration reference for Claude Enterprise MCP tunnels covers both.

Her next project makes access to those settings necessary. Members can't sign in because only the co-op's network can reach its identity provider. Sending Claude's calls to that OAuth authorization server through the tunnel requires a running tunnel, a configuration that she can edit, and a route to the MCP server.